# Copy edit: tightening a wiki entry about dynamic workflows

An engineer drafted an internal wiki entry on dynamic workflows, the Claude Managed Agents feature with which an agent writes a program that runs many agents (a workflow) and starts executions of it (workflow runs). The editor changed four sentences.

**Draft:** "Support is fullest on the Claude API, and the cloud platforms trail behind."
**Edit:** "The Claude API, Claude Platform on AWS, and Claude Models on Google Cloud (Anthropic managed) offer the same support: through the Managed Agents API, in beta, for all models."
The three platforms have identical availability, so the ranking had to go.

**Draft:** "The feature is stable on newer models such as `claude-opus-5-6`."
**Edit:** "The feature is in beta on every model, `claude-opus-5-6` included, and on every platform that offers it."
No pairing of model and platform has dynamic workflows out of beta.

**Draft:** "Zero data retention (ZDR) and HIPAA are both unavailable, apart from self-hosted setups."
**Edit:** "The status is 'Not eligible' for both ZDR and HIPAA. ZDR has an exception for self-hosted Managed Agents under Legacy ZDR. HIPAA has no listed exception."
The draft stretched the exception to cover HIPAA and dropped its Legacy ZDR condition.

**Draft:** "These terms concern the sessions endpoint."
**Edit:** "These terms apply to `/v1/agents`, `/v1/sessions` and `/v1/environments`."
All three endpoints are listed as applicable. Each is not eligible for HIPAA, and each is not eligible for ZDR except in the self-hosted Legacy ZDR case.